A freelance developer building a travel planner on Claude has a home-made workaround for her 300 tools. She keeps hand-written lists of which tools go with which screen, and she edits those lists whenever a feature changes. She would prefer that Claude ask for what it needs.

Semantic tool search fits this goal, and the Claude Cookbook recipe "Tool search with embeddings" teaches it in Python with the `anthropic` SDK and `claude-sonnet-5-5`. The pattern treats tools as discoverable resources. Instead of front-loading hundreds of tool definitions, she gives Claude a single tool named `tool_search`, which returns relevant capabilities on demand. The search is implemented client-side and uses semantic embeddings to discover tools based on the context of the task. Her 300 definitions stay in a tool library that `tool_search` looks through.